Hours into a session, a novel-editing assistant condenses the conversation and discards everything that came before the summary. A manuscript consistency check started in those early turns finishes afterward, and delivering its findings fails.

Dropping the messages before a `compaction` block, like trimming history, can remove an async tool call from `messages`. The findings are a late result, one that follows the call's earlier result, and the Claude Messages API finds no async call with its `tool_use_id`. It returns the 400 error ``unexpected `tool_use_id` found in `tool_result` blocks``.

If the app kept its own copy, put the missing messages back. They have to include both the call and its results. Without a copy, drop every result of that call. Claude doesn't receive dropped output, so return the findings from a later tool call, such as one that reports the work's status, if they're still needed.